/policy-diff is a skill in the Regulatory Legal plugin for Claude Cowork. It diffs a specific regulatory change against the indexed policy library, meaning the team's current policies as the plugin has indexed them. The skill is already structured to read a new rule against those policies and pull out two things: which policies the rule touches and where the gaps are.